**Q: Need a shell command to spot-check Access Transparency events before I write real code. Which header takes the key?**

Put your Compliance Access Key in the `x-api-key` header. Access Transparency events, the records of Anthropic personnel viewing your covered content, are read from the Compliance API Activity Feed. This command fetches up to 50 of them:

```bash
curl --fail-with-body -sS -G \
  "https://api.anthropic.com/v1/compliance/activities" \
  --data-urlencode "activity_types[]=anthropic_access" \
  --data-urlencode "limit=50" \
  -H "x-api-key: $ANTHROPIC_COMPLIANCE_ACCESS_KEY" \
  -H "anthropic-version: 2026-10-21"
```

The query is built with `-G` and two `--data-urlencode` options: one selects the `anthropic_access` activity type and the other sets `limit=50`. The second header sends `anthropic-version: 2026-10-21`. The Compliance API has to be on for your organization before the feed can be read.